**Lab exercise: brevity mode for a math tutor on Claude Sonnet 5.6**

*Setup.* A tutoring app runs on Claude Sonnet 5.6 through the Claude API, with prompt caching on a stable system prompt. Forty turns in, the operator switches on a terse mode.

*Task 1: deliver the switch without losing the cache.* Do not touch the top-level `system` field. It renders ahead of the whole history, so an edit forces all cached turns to be re-processed uncached. Use a mid-conversation system message instead: a `role: "system"` entry added to `messages[]`, intended for mode switches, updated context and dynamically injected state. Claude Sonnet 5.6 supports it without a beta header; check the platform too.

```json
"system": [{"type": "text", "text": "<stable core>", "cache_control": {"type": "ephemeral"}}],
"messages": [
  ...history,
  {"role": "user", "content": "..."},
  {"role": "system", "content": "Terse mode enabled - keep responses under 40 words."}
]
```

The `system` block is byte-identical to earlier requests, and the instruction lands behind the cached history.

*Task 2: confirm the position.* The entry comes after a user message and ends the array, which is valid. It may also follow an `assistant` message that ends in server-tool use. If anything comes after it, that must be an `assistant` turn.

*Task 3: handle the calculation case.* Suppose the latest user turn is "What is 17% of 2,340? Number only". On Claude Sonnet 5.6, a system entry placed directly after a question that wants just a calculation's result can cause the model to skip thinking and answer incorrectly. For that turn, move the operator text into the user message, ahead of the question:

```json
{"role": "user", "content": [
  {"type": "text", "text": "Terse mode enabled - keep responses under 40 words."},
  {"type": "text", "text": "What is 17% of 2,340? Number only"}
]}
```